**Q: I track AI adoption at large financial firms. Did JPMorganChase widen its rollout of Anthropic's Claude Code in late 2026, or am I misremembering?**

You remember correctly. An article dated Nov 9, 2026 on Anthropic's Claude enterprise announcements page reported it under the headline "JPMorganChase expands Claude Code to more employees across the firm". The product named is Claude Code, and the change reported was an expansion in who at JPMorganChase had it, reaching more employees across the firm.